`RoleDigest` is a 20-character value specific to one setup of customer-owned storage on Amazon S3, part of Enterprise Frontier Safeguards (EFS, in beta). It sits in the middle of every IAM role name that gives Anthropic access to your bucket:

```
anthropic-efs-<RoleDigest>-<ending>
```

There are seven endings: `ingest`, `read`, `maintenance`, `media-erasure`, `verify`, `transcripts` and `review`. Each of the seven roles allows one kind of work.